Growers using a crop-planning service sometimes get the "your plan has started" text message twice for one job. The developer sends it each time the job reports that it is running.

That behavior matches how `workflow_run.status_running` works in Claude Managed Agents (beta), for agents with dynamic workflows turned on. The event is sent when a workflow run starts and again when the run resumes after a pause at the session's budget. The fix is to remember each `workflow_run_id` and send the text only the first time.

Three timing details matter here. The start can come a while after `workflow_run.created`, so creation is the wrong trigger for the text. A run that is idle from the start might get `workflow_run.status_idle` first. A resume after an interrupt might not send `workflow_run.status_running`, so counting these events can undercount resumes.